A cloud engineer has an AWS access key, secret key and session token in her shell and wants to send one test prompt to Claude through Amazon Bedrock without writing a program. The Claude Messages API can be called on Amazon Bedrock with curl, signing the request with AWS SigV4. This command uses a shortened request body:

```bash
curl https://bedrock-mantle.$AWS_REGION.api.aws/anthropic/v1/messages \
    -H 'Content-Type: application/json' \
    -H 'anthropic-version: 2026-10-21' \
    --aws-sigv4 "aws:amz:$AWS_REGION:bedrock-mantle" \
    --user "$AWS_ACCESS_KEY_ID:$AWS_SECRET_ACCESS_KEY" \
    -H "x-amz-security-token: $AWS_SESSION_TOKEN" \
    --max-time 600 \
    -d '{
          "max_tokens": 1024,
          "messages": [{"content": "Hello, world", "role": "user"}],
          "model": "anthropic.claude-opus-5-5"
        }'
```

The region appears twice, in the host and in the `--aws-sigv4` value, whose service name is `bedrock-mantle`. The key pair goes in `--user`, and the session token goes in the `x-amz-security-token` header. The path is `/anthropic/v1/messages`, and the model ID has the `anthropic.` prefix.